Microsoft Foundry offers Claude's PDF support as a stable feature, with one condition attached to a particular source type. A `file_id` source references a PDF that was uploaded earlier through the Files API. On Microsoft Foundry, a `document` content block that uses this kind of source works only when the deployment is a Hosted on Anthropic deployment.